**Glossary: identifiers in a cURL request for EFS customer-owned storage**

Enterprise Frontier Safeguards (EFS), a beta program, offers customer-owned storage, which keeps a workspace's Sealed Safety Data in a bucket in your own cloud account. The entries below explain the names you meet when you set up a Google Cloud Storage bucket through the Admin API with cURL.

**`org:admin`.** The scope that the access token must carry for every setup request. The scope alone isn't enough: the account that the token belongs to must also have the admin role.

**`$ANTHROPIC_AUTH_TOKEN`.** The shell variable that a cURL command reads the access token from.

**`authorization: Bearer`.** The header in which cURL presents that token.

**`anthropic-version: 2026-10-21`.** The API version header. It goes on every cURL request in this setup.

**`anthropic-beta: efs-2026-10-01`.** The beta header for EFS. In cURL it always travels with the version header, so no setup request has one without the other.

Together, the three headers look like this as cURL arguments:

```bash
-H "authorization: Bearer $ANTHROPIC_AUTH_TOKEN" \
-H "anthropic-version: 2026-10-21" \
-H "anthropic-beta: efs-2026-10-01"
```

**401.** The error that tells you to replace the token. These access tokens are short-lived, so get a new one and store it in `ANTHROPIC_AUTH_TOKEN` again.

**`error.details.error_code`.** The field of the response body to read when the Admin API refuses a request. If you switch from cURL to the `ant` CLI, the field shows up in the command's output, because the CLI prints the response body in full.